Reasoning comes before the answer in Anthropic's example prompt for classifying customer support tickets. The response is to begin by quoting the ticket's most relevant parts, relating every category to the ticket, weighing arguments for and against each, and ranking the top 3 likeliest categories, all within `<classification_analysis>` tags. Only then does a `<classification>` block give the chosen `<category>` and a concise `<reasoning>` summary. This ordering belongs to the improved prompt in the prompt-improvement example on Anthropic's coding solutions page, claude.com/solutions/coding.